A developer at a travel booking company manages access from configuration files. Her pipeline already creates groups in the company's Claude Enterprise (claude.ai) organization. The next ticket says to define a new permission set for support leads and link it to their group, all from code, and she cannot find a write call for it.

No such call exists. The Admin API reads custom roles and their group attachments but cannot change either. An admin creates or edits the role, and attaches it to the group, in claude.ai organization settings at https://claude.ai/admin-settings.

The pipeline can still verify the outcome. `GET /v1/organizations/rbac_roles/{rbac_role_id}/permissions` returns what the role grants, and `GET /v1/organizations/rbac_groups/{rbac_group_id}` shows the custom roles attached to the group. She turns the ticket into a manual settings step, followed by an automated check that compares those reads with her configuration file.